**The user message in a pre-built Agent Skills request**

The user message in a Claude Messages API request with a pre-built Agent Skill is a plain description of the task, and it can state the size or content wanted. Three examples, each sent to `claude-opus-5-6` with the matching Skill in `container.skills` and code execution enabled:

- `pptx`: "Create a presentation about renewable energy with 5 slides"
- `docx`: "Write a 2-page report on the benefits of renewable energy"
- `xlsx`: "Create a quarterly sales tracking spreadsheet with sample data"